**`STYLE_GUIDE.md` as the check in a code-free Agent Skill**

`STYLE_GUIDE.md`, or any similar reference document, can act as the "validator" in an Agent Skill on Claude Platform that contains no code. A validator is whatever the work is checked against; here Claude does the checking by reading the guide and comparing the draft with it. The Skill spells out the loop:

```markdown
## Content review process

1. Draft your content following the guidelines in STYLE_GUIDE.md
2. Review against the checklist:
   - Check terminology consistency
   - Verify examples follow the standard format
   - Confirm all required sections are present
3. If issues found:
   - Note each issue with specific section reference
   - Revise the content
   - Review the checklist again
4. Only proceed when all requirements are met
5. Finalize and save the document
```